**Input and output guardrails for customer service chatbots built on Claude**

A guardrail is a measure applied to what enters or leaves a chatbot in order to limit risk. In customer service, three risks matter most: misuse, out-of-scope queries and inappropriate responses. Anthropic, whose example insurance support bot runs on `claude-opus-5-6`, describes Claude as inherently resilient to these scenarios. A deployment can still add further protection, and the recommended steps fall into three groups.

**Accuracy.** Hallucination is reduced with fact-checking mechanisms and with citations, both of which ground a reply in the information supplied to the model. A separate cross-check verifies that the agent's answers agree with the company's policies and with known facts.

**Resistance and stability.** A jailbreak is an attempt by a user to exploit model vulnerabilities so that the bot produces inappropriate content. Harmlessness screens and input validation are among the methods for mitigating it. Work on output consistency serves a related goal, which is to stop Claude from shifting style or dropping its character, even as an interaction becomes long and complex.

**Business and privacy limits.** Three measures belong here:

- The agent should avoid contractual commitments, meaning that it makes no promise and enters no agreement without authorization.
- A competitor mention filter maintains brand focus by keeping rival products and services out of replies.
- Personally identifiable information (PII) is stripped from responses, with an exception only where including it is explicitly required and authorized.